A fintech engineer wrote her own checker for the Access Transparency transparency log (beta), with the trusted signing key's fingerprint hard-coded. She wants to avoid an outage on the day Anthropic starts signing checkpoints, the log's signed statements, with a different key.

Anthropic gives notice. A planned rotation and its switch date are announced at least 30 days ahead under Published key fingerprints in the transparency log documentation, along with what changes on that date and when to upgrade `axt-verify`, Anthropic's open-source verifier.

What her checker needs depends on how it trusts keys:

- A verifier that pins the published fingerprints needs the new fingerprint and its switch date before that date arrives.
- A verifier that holds the verifier key set locally fetches the set again when it meets a signature whose key hash it does not hold.

Her design pins fingerprints, so she ships the update during the notice period.